A copyright infringement notice is how a copyright owner tells Anthropic that someone using Claude appears to be infringing their copyright. The owner sends Anthropic notice of the alleged infringement, and Anthropic takes appropriate action under the U.S. Digital Millennium Copyright Act (DMCA) or applicable local copyright laws, as well as the EU Digital Services Act. The notice describes an alleged infringement, and Anthropic reviews it, where possible, before telling the sender its decision.